**Q: I'm reviewing a teammate's Claude Code plugin with several agents. What should I look for, and what are the usual mistakes?**

The quick reference in the plugin-dev agent-development skill (anthropics/claude-plugins-official) works as a review list. Each agent's `description` should name 2-4 trigger scenarios as prose, and the detailed worked scenarios belong in a "When to invoke" section of the body, written as prose bullets. The `model` field should be `inherit` unless there is a specific need for another model. Tools should follow least privilege, meaning only the minimum that the agent needs. The skill warns against generic descriptions without trigger scenarios, giving all agents the same color, granting unnecessary tool access and skipping testing. It also cautions against omitting triggering conditions and writing vague system prompts.